**Migration memo: moving a bash tool agent from Claude Sonnet 4.6 to Claude Opus 5.6**

Our agent uses the Claude bash tool, a client tool in which Claude requests shell commands and our application runs them. We plan to change the model from `claude-sonnet-4-6` to `claude-opus-5-6`.

**Support.** The bash tool is available on every model through the Messages API, so both models have it. Requests still go to `/v1/messages` with the `bash` tool included. With the Python SDK the new call is:

```python
client = anthropic.Anthropic()

response = client.messages.create(
    model="claude-opus-5-6",
    max_tokens=1024,
    tools=[{"type": "bash_20250124", "name": "bash"}],
    messages=[
        {"role": "user", "content": "List all Python files in the current directory."}
    ],
)
```

**Fixed overhead.** The tool's definition is counted as input tokens, and the count depends on the model generation:

| Model group | Input tokens added per request |
| --- | --- |
| Claude 4.6 and earlier (our current model) | 244 |
| Claude 4.7 and later, plus Claude Mythos Preview (our new model's group) | 325 |

The move therefore adds 81 input tokens to each request for the definition alone. Neither figure includes the tool use system prompt, which is set per model and applies whenever a request contains any tool. Our estimates need that prompt as a separate line.

**Hosting.** We call the Claude API today. If we later change platforms, the bash tool is also offered on Amazon Bedrock, Amazon Bedrock (bedrock-runtime), Claude Platform on AWS, Claude Models on Google Cloud (Anthropic managed), Claude Models on Google Cloud (Google managed) and Microsoft Foundry.